Inbound sales inquiries do not all call for the same reply: a qualified prospect, an urgent one, an ambiguous one and one asking for work the business doesn't do each need a different shape of answer. Scheduled runs also need a set summary for the owner. Anthropic's Small Business plugin covers both in its speed-to-lead skill, where reply structures for the Qualified, Hot, Unclear and Out of scope buckets and the digest format are written down in a reference file named `response_patterns.md`, published in the anthropics/knowledge-work-plugins repository on GitHub.